**Before and after: what four Anthropic API features changed for developers**

On May 22, 2025, Anthropic released four agent features in public beta and presented them together with Claude Opus 4 and Sonnet 4. Each can be understood by contrast with the alternative way of working.

**Reaching external tools.** Connecting Claude to Model Context Protocol (MCP) servers previously required developers to build their own client harness. The MCP connector replaced that work with a remote MCP server URL added to the API request. It works with any remote MCP server, Zapier's and Asana's among them, and needs no client code, because the Anthropic API automatically handles connection management, tool discovery and error handling.

**Supplying documents.** Instead of managing file uploads in every request, developers using the Files API upload a document once and reference it repeatedly across conversations. Anthropic says the benefit is particularly relevant to applications with large document sets, such as knowledge bases, technical documentation or datasets.

**Analyzing data.** A model that only suggests code leaves the developer to run it separately. The code execution tool lets Claude handle the analytical task end-to-end: within a single interaction it can load datasets, produce exploratory charts, find patterns and iteratively refine its outputs according to execution results.

**Keeping prompts cached.** The standard time to live (TTL) for prompt caching is 5 minutes. Extended prompt caching added a second choice, a 1-hour TTL, which lasts 12 times longer and carries an additional cost. Developers can pick either one.